**Lines that open with U+2014 in a Compliance API response**

A plain-text response whose last lines begin with an em dash (U+2014) and follow the pattern `— <origin> <base64>` is a C2SP signed note. Each such line is the signature of one key, so several can appear. Above them, separated by a blank line, sit the log's origin, its decimal tree size and its base64 root hash, each on a line of its own. This is the latest checkpoint of the beta Access Transparency transparency log, returned by `GET /v1/compliance/transparency_log/checkpoint`.